A real-estate chatbot team wrote a shell loop that asks the local SPIRE Agent for a token, saves it to a file, sleeps, and repeats. The loop keeps Claude API authentication alive, but nobody wants to maintain it.

The spiffe-helper sidecar utility replaces it. In Workload Identity Federation with SPIRE, the chatbot presents a JWT-SVID, a signed JSON Web Token carrying its workload identity, to Anthropic's token-exchange endpoint. SPIRE's default token lifetime is 5 minutes, so rotation has to be continuous.

The helper does four things. It connects to the SPIRE Agent socket, fetches a JWT-SVID for a given audience, writes the token to a file, and refetches it before expiry. It runs in daemon mode by default, and `daemon_mode = true` states that explicitly. For the Claude API, the audience set in `jwt_audience` is always `https://api.anthropic.com`.